**What hardware does Claude run on in Microsoft Foundry?**

NVIDIA GB300 GPUs, according to an NVIDIA statement in the announcement of Claude's general availability in Microsoft Foundry. The statement reads: "With Claude now available in Microsoft Foundry running on NVIDIA GB300 GPUs, more organizations can run advanced, specialized AI agents with the performance, scale and security needed for production." NVIDIA also said that it uses autonomous AI agents every day to help its teams move faster and think bigger, and that Claude models bring strong reasoning, coding and enterprise capabilities that are valuable for complex technical work.